The backend of an esports tournament bot contains a helper that copies every general setting into each action's own settings before calling Claude, in case a partial entry wipes out the rest.

That helper is unnecessary, because the MCP connector merges values itself. In this beta Messages API feature, an `mcp_toolset` in `tools` configures the tools of a remote Model Context Protocol (MCP) server. Each setting is resolved separately, from highest precedence to lowest:

1. The tool's entry in `configs`
2. The set-level `default_config`
3. The system defaults, `enabled: true` and `defer_loading: false`

A field missing from one layer comes from the layer below.

```json
{
  "type": "mcp_toolset",
  "mcp_server_name": "brackets",
  "default_config": {"enabled": false},
  "configs": {"get_standings": {"enabled": true}}
}
```

For `get_standings`, `configs` overrides `default_config` and turns it on. Neither layer sets `defer_loading`, so it falls through to `false`.